Letting a subagent fall back to the session's default model counts as a loggable deviation during a rule stress test. Every call instead names its model by role: the reviewer model goes to reviewers and to the diff inspector that compares translations, while the implementer model goes to the translators, the pilot implementer and, unless the Model plan directs differently, the fixers. This assignment is spelled out in the stress-test prompt (`prompts/03-stress-test.md`) of the Claude Code Migration Kit from Anthropic.